**Q: My understanding is that I can do most of the oncall-kit setup from Claude Code on my laptop and only need Slack at the end. Right?**

Yes. In the `oncall-setup` skill from Anthropic's oncall-kit repository, Phases 0–3 work either in the Slack channel or in a local Claude Code session in the repo. Phase 4 (Install) requires the channel. For it, `@Claude` must be invited to the on-call channel and to each alert channel to watch, and a Claude org Owner must add the repo to the channel's access bundle. The kit's `TAG-SETUP.md` separates what you can do alone from what needs the Owner, and it contains a paste-ready request message.